# Decision guide: where to read session state in the TypeScript Agent SDK

Several TypeScript Agent SDK methods describe a running Claude Code session. In the code below, `q` is the Query object that `query()` returned.

| Question | Where to look |
| :- | :- |
| How many tokens do MCP server instructions use? | The `mcp_instructions` row of `categories` from `getContextUsage()` |
| Which subagents did the session start with? | `supportedAgents()` |
| Which subagents exist after a plugin reload? | `agents` in the `reloadPlugins()` response |
| Which commands and MCP servers exist after a reload? | `commands` and `mcpServers` in the same response |
| Did plugins load cleanly? | `error_count` in the same response |

**Instruction tokens.** MCP server instructions are usage notes supplied by connected servers, which Claude Code places in context. Select their row by `id`, a field available from Agent SDK v0.3.304:

```typescript
const usage = await q.getContextUsage();
const row = usage.categories.find((c) => c.id === "mcp_instructions");
```

When no connected server supplies instructions, the lookup yields `undefined`.

**Subagents.** The list from `supportedAgents()` is captured at initialization and stays that way. After a reload, take the set from the reload's own result:

```typescript
const result = await q.reloadPlugins();
console.log(result.agents);
```

**Everything else after a reload.** The result is an `SDKControlReloadPluginsResponse`, whose collections describe the session once the call is done. `commands`, `agents` and `mcpServers` reuse the shapes returned by `supportedCommands()`, `supportedAgents()` and `mcpServerStatus()`, so existing rendering code for those methods can consume them. `plugins` lists the loaded plugins, and `error_count` counts the errors that occurred while loading plugins.